The rates for a refusal partway through the response govern one case in Resumable Messages, the beta Claude API feature for continuing a paused turn. The case is a resuming request that is refused after the API has begun to replay the incomplete block, meaning the block left unfinished at the pause. The developer pays for that request's input and for any new output it produced. These rates hold whatever refusal category is reported.